Either slow down engineering or speed up every other part of product development: that was the choice Canto faced once 3X productivity spread among its engineers, according to CEO Wain Kellum in Anthropic's customer story on the company's use of Claude. He said, "you don't have to trade speed for quality, but you do have to redesign the workflows and let AI tools do much more of the work." With job responsibilities and the Product–Engineering partnership also needing a rethink, Canto's answer was a new AI-driven product development lifecycle.